Mei is migrating a web app to a new HTTP client. She feeds Claude Code one file, waits, checks the result, and names the next file. There are many files left, and the afternoon is slipping away.

Describing the whole job at once is the better approach, because it lets Claude Code parallelize the refactor with subagents. Subagents are specialized agents that Claude can spin up for large jobs, and they work in parallel without cluttering the main conversation. Instead of continuing file by file, Mei writes one request that covers the full scope:

```
update every API call in src/ to use the new client
```

Claude often brings in subagents on its own for a multi-file refactor like this, so she does not have to define custom ones first.